Aggregated historical operational enrollment data, data on populations and countries, and standardized site data all become available to Claude through a single Medidata service. That service is Site Ranking, part of the Medidata connector in Claude, which ranks clinical trial sites by predicted enrollment rate. Reaching these three data types requires a subscription to Medidata's Intelligent Trials/Study Feasibility application, and queries have to match the access included in that subscription.